**Q: I'm pretty new to Claude Code. I opened the Skills list and some entries say "claude.ai sync" next to them, but I don't remember installing those in my terminal. What does that tag mean?**

The label "claude.ai sync" marks skills that came from your claude.ai account. Skills and plugins you've enabled on claude.ai sync to Claude Code sessions in the terminal that are signed in with the same account, and synced skills appear in Claude Code's Skills list with that label. That explains why you see them without a second install. If Claude edits one of these synced skills in the terminal, Claude Code tells you the change isn't saved to your account and how to save it. To opt out of skill syncing, set `syncClaudeAiSkills` to `false`.